`always_allow` on an `mcp_toolset` lets an MCP server's tools run without confirmation in Claude Managed Agents (beta). Use it only for a server that you trust. This Python call declares a GitHub MCP server, enables the agent toolset, and adds an MCP toolset that points at the server by name:

```python
agent = client.beta.agents.create(
    name="Dev Assistant",
    model="claude-opus-5-6",
    mcp_servers=[
        {"type": "url", "name": "github", "url": "https://mcp.example.com/github"},
    ],
    tools=[
        {"type": "agent_toolset_20260401"},
        {
            "type": "mcp_toolset",
            "mcp_server_name": "github",
            "default_config": {
                "permission_policy": {"type": "always_allow"},
            },
        },
    ],
)
```